A key that needs `read:analytics`, or any other scope outside the Compliance API, is beyond what an organization owner can create in a Claude Enterprise organization on claude.ai. Owners at that level are confined to Compliance API scopes, on keys for their own organization only. When a program's Enterprise Admin API key (the key for APIs that manage and report on the organization) calls for wider scopes, the person to ask is the primary owner, who may choose whichever scopes it needs.